**Looping over a document that won't fit in one prompt**

Omar indexes book-length technical standards in Python. He has a list `chunks`, a `retriever`, and a function `add_context(text_chunk, source_text)` that asks Claude for a situating snippet and returns it placed before the chunk. Passing a whole standard as `source_text` exceeds Claude's context window.

Claude Academy's contextual retrieval pattern for large documents builds a smaller context for each chunk from two opening chunks and up to two preceding ones:

```python
num_start_chunks = 2
num_prev_chunks = 2

for i, chunk in enumerate(chunks):
    context_parts = []
    context_parts.extend(chunks[: min(num_start_chunks, len(chunks))])

    start_idx = max(0, i - num_prev_chunks)
    context_parts.extend(chunks[start_idx:i])

    context = "\n".join(context_parts)

    contextualized_chunk = add_context(chunk, context)
    retriever.add_document({"content": contextualized_chunk})
```

The first slice takes the start of the document and the second takes the chunks just ahead of position `i`. They are joined with newlines, and each contextualized chunk is stored under the `"content"` key.